A new hire at a bicycle-repair chat service is drawing the system diagram. The app sends Claude only the latest messages each turn, so she asks which disk holds the rest of the conversation on the API side.

No disk holds it. The app uses message threads, a Claude Messages API beta (header `message-threads-2026-08-12`) in which the `thread` field asks the server to keep the conversation briefly. The API holds the thread in memory, encrypts it under a server-managed key, and never writes it to durable storage. The thread expires 5 minutes after its last request and is deleted no more than 1 hour after its last use.

Her diagram should show the app's own history as the lasting copy. It should also carry one label that in-memory handling doesn't change: message threads are not eligible for ZDR (zero data retention).